# Comparison: Session Creation With and Without S3 Resources on Amazon Bedrock

In the beta Claude Managed Agents API for Amazon Bedrock, a Create Session request can include `initial_events`, which are events delivered to the new session right after it is created. How such a request treats the session's sandbox depends on whether the session uses S3.

| Question | Session with an `s3_mount` or `s3_object` resource | Session with no S3 resource and no S3 skills folder |
|---|---|---|
| Does the request wait for the sandbox? | No. It tries to start the sandbox and does not wait. | It can wait. |
| What if the sandbox does not start? | The session is still created. | The request can fail. |

**With an S3 resource.** A successful create request does not show that the sandbox started, because the request does not wait for it. Trouble appears in `session.error` events. These report a failed mount or copy, or a `working_directory` that cannot be created. That list is not exhaustive, since the events can report other causes too. Any messages the session accepted in `initial_events` are kept when the sandbox does not start, so the caller should not send them again.

**Without S3.** The second column's behavior requires both conditions: the session has no S3 resource, and it has no S3 skills folder. In that case a request with `initial_events` can wait for the sandbox, and the request itself can fail if the sandbox does not start.

A client that creates both kinds of session has two places to look for a sandbox problem: the `session.error` events in the first case and the outcome of the create request in the second.